A maintenance engineer checking the morning floor map saw a milling machine in grey that still carried one number, and he could not tell whether its data had gone missing entirely or only in part.

The label on the shape settles it. In the claude-for-manufacturing plugin, the floor layout contract tells `daily-production-report` how to draw a machine whose row in the figures block is present but whose OEE (overall equipment effectiveness) is missing. The floor view marks it "OEE N/A" in grey, shows its availability, and lists the reason. That matches what the engineer saw: the remaining number is availability, and the listed reason explains the missing OEE.

A machine with no figures-block row at all is handled differently. It is also grey, but it reads "No data" and stays out of every average.